Mistakes in the URL saved for an AI security server are reported differently depending on what is wrong. In Claude Enterprise Inference hooks, a scheme other than `https://`, a port other than 443 or an unparseable string stops the request before it is sent; this is `DlpWebhookBlockedError`, and it has no effect on the circuit breaker. A host written as `localhost`, a private or internal IP, or an IPv6 address gives `DlpWebhookDisallowedAddressError`, which adds toward tripping the breaker everywhere but shadow mode. When only DNS resolution leads to such an address, look for `DlpWebhookTransportError`.